SEP-2149, titled "MCP Group Governance and Charter Template", is a Specification Enhancement Proposal (SEP) for the Model Context Protocol (MCP). Its type is Process. David Soria Parra and Sarah Novotny authored it, David Soria Parra also served as sponsor, and its creation date is 2025-01-15. The proposal has reached Final status, which means it is preserved as a historical record of the design as it was accepted. Protocol changes made after finalization do not appear in it. The authoritative requirements are in the current MCP specification and its changelog.